**Q: We call several Claude models from one workspace: a coding agent, a summarizer and a nightly batch job. Only the coding agent should run under Enterprise Frontier Safeguards. Is there a per-model or per-request switch?**

The workspace is the unit of control. On Claude Platform on AWS, once Enterprise Frontier Safeguards (EFS, in beta) is turned on for a workspace, it applies to every request sent to that workspace, whichever model the request targets. To cover only part of your traffic, divide it across workspaces. In your case, give the coding agent its own new workspace with EFS on, and leave the summarizer and the batch job in a workspace where EFS stays off. The Default Workspace can't use EFS, so it can't be the EFS side of that split.